**Strict server tools**

A strict server tool in the Claude API is a server tool under strict tool use, the mode set with `strict: true` that makes tool inputs follow a JSON Schema. Such a tool runs only when the call to it matches that schema, so a mismatched call doesn't execute. Code execution is the exception: the rule that limits a strict server tool to matching calls doesn't cover it.